**Which `rm` targets Claude Code started flagging in September 2026**

An `rm` command can hide its real target behind a variable. On September 23, 2026, Claude Code 2.1.281 began flagging a removal aimed at a variable that was derived from the working directory, and one aimed at a shell variable with a top-level directory name after it. A backslash-only target was flagged from that release onward as well. All three patterns were added to the safeguard that the release notes call the dangerous-rm check.